**How do I fetch only the remote sessions that changed since my last poll?**

*My job pulls the whole remote session list from Claude's Compliance API every run and diffs it locally. It feels wasteful. Can the API do the filtering?*

It can. As of December 3, 2026, the Compliance API's remote session list can return just the sessions that have had activity since a time you give it. Two parameters work together: set `order_by=updated_at`, and add either `updated_at.gte` or `updated_at.gt` with your cutoff time as the value. Use the time filter together with that ordering. A polling job can then ask for sessions with new activity on each run, in place of downloading everything and comparing.